Every Monday, Jonas repeats the same chore for the skincare company where he manages operations: look at the online shop, look at the books, look at the stock system, then tell the team what he found. He wonders whether these could be handled together, and regularly.

His stock system is Katana Cloud Inventory, inventory management software for product businesses. Its listing in the Claude marketplace includes a feature headed "Work across your tools," which makes two claims. First, Katana can be combined with a user's store, accounting and team chat connectors, the links that bring those other services into Claude. Second, checks and updates can be run on a schedule. For Jonas, the first claim covers the systems in his Monday round, and the second covers the fact that he does it every week.